**Q: When the operations step of the clinical trial protocol skill finishes, what does it change in the intervention metadata file?**

Step 4 (operations and statistics) of the clinical-trial-protocol skill, in Anthropic's anthropics/life-sciences GitHub repository, makes two edits to `waypoints/intervention_metadata.json`. It adds "04-protocol-operations" to the `completed_steps` array, and it sets `protocol_status` to "sections_complete". That status reflects that every protocol section has been generated while the final concatenation is still pending in Step 5. The edit to this file is separate from the one Step 4 makes to `waypoints/02_protocol_metadata.json`, which also receives the "sections_complete" status.